An app for $100, taken from idea to App Store publication in under one hour: Anthropic reports these two figures in its customer case study on Vibecode, the mobile app builder powered by Claude. The comparison points given are an average development cost of $50,000, a traditional range of $10,000 to $50,000 or more, and timelines that used to run for months.